# Checklist: before and after routing Safety Cases to your own bucket

Use this list for a Claude Platform workspace that uses Enterprise Frontier Safeguards (EFS), a beta offering, with customer-owned storage, meaning a bucket in your own cloud account that holds the workspace's Sealed Safety Data.

**Before you change anything**

- Accept that Transcripts come with Safety Cases. There is no option to receive one kind only or to split them across buckets.
- Confirm that the bucket can receive them, and select it for the workspace only after that.

**On the workspace's Data retention page in the Claude Console**

- Look for **Safety Case and Transcript storage** with the **Enterprise Frontier Safeguards** card selected. If the setting isn't shown, contact your Anthropic account team.
- Choose the bucket under that setting, and choose the identical bucket under **Sealed Safety Data storage**.
- Compare the two selections before saving. A successful save proves little when they differ, because the other bucket might not receive Transcripts and Safety Cases.

**Once files arrive, know where to look**

- `transcripts/` holds Transcripts, written by Anthropic.
- `review-cases/`, `review-summaries/`, and `review-notices/` hold Safety Case files, also written by Anthropic.
- `review-responses/` holds your team's responses. Your team is the writer there, and no Anthropic role is able to write, change, or delete those files.
- Remember that none of these files stays indefinitely. The lifecycle rules in the setup file expire each kind, responses included, after the number of days set for it.